Whether a company is buying or selling decides which playbook governs a contract. A supplier of goods or services across the table makes the company purchasing-side, while a customer buying its product or service makes it sales-side. Reseller agreements, partnerships and revenue shares may not show the answer plainly, and then the user should be asked. Settling this question before any playbook position is applied is a required step in vendor-agreement-review, a skill in Anthropic's Commercial Counsel plugin.